At least one name has to appear as Extension Maintainer in a repository's `MAINTAINERS.md`, and a working group or interest group has to be associated with the effort. The specification text, meanwhile, expresses its rules with the MUST, SHOULD and MAY keywords of RFC 2119. Together these three conditions are the stated requirements for an extension to the Model Context Protocol (MCP), meaning an optional addition that defines capabilities beyond the core protocol.